**Annotating `input` in a Python desktop driver**

Type hints for the `input` parameter of a computer tool method all resolve to one module per language. That covers field-bearing tools like `key` as well as the four with no input fields, namely `screenshot`, `cursor_position`, `left_mouse_down` and `left_mouse_up`. For a subclass of the beta class `BetaAbstractComputerToolset20260801`, Python code imports them from `anthropic.types.beta`, while TypeScript code uses `@anthropic-ai/sdk/resources/beta`.

```python
from anthropic.types.beta import (
    BetaComputerCursorPositionInput,
    BetaComputerKeyInput,
    BetaComputerScreenshotInput,
)
```